Tax season is approaching, and a bookkeeping app expects its agent traffic on self-hosted Claude Managed Agents to jump. The developer on call asks whether the automated review of sessions has any ceiling, or whether one very busy day could produce unbounded review charges.

A ceiling exists. Risk detection, the self-hosted Managed Agents feature that runs checks to review agent sessions, has a daily spend limit. Checks stop at $2,000 USD per day, and the limit is measured at list prices.

The spend comes from model calls: each review calls Claude Haiku 5.5 through the server's inference provider, which bills the company. If the team wants to spend less than the limit allows, an administrator can select fewer agents to review. Administrators can also watch the last completed check's cost on the **Risk detection** page as traffic rises.